**The "This table" export from Claude for Government tenant analytics has `estimated_spend_usd`, not the longer column name in the other files. I take it this one is after discounts?**

It isn't. In the **This table** file from the tenant admin portal's **Analytics** page (beta), `estimated_spend_usd` is the same estimate that the other files call `estimated_spend_usd_before_discounts`. It covers usage on self-managed tiers, before any discount in your agreement, and it isn't your invoice.

Usage on Anthropic-managed tiers appears as 0 in `estimated_spend_usd`. The other files leave the amount empty when all of a line's requests ran on Anthropic-managed tiers. A 0 in **This table** can therefore sit on a row that has real requests and tokens.